"We already split them, one workspace per farm," says a developer at a crop-forecasting service during a design review. Each farm uploads its own untrusted modeling code, which an agent executes in self-hosted sandboxes on Claude Managed Agents (beta). The service reaches Managed Agents through Claude Models on Google Cloud (Anthropic managed), and all those workspaces live in one Google Cloud project.

That split does not narrow access. The worker, which is the process that claims work items and serves sessions, signs in with Google Cloud credentials. Its IAM role covers every workspace in the project, so adding workspaces inside that project puts no limit on what the worker can reach. Workspace-and-environment separation is the pattern for workers holding an environment service key, which is scoped to one environment's work queue. On Google Cloud, the developer should instead give each untrusted workload its own project.